Every loan agreement that reaches a museum's collections software looks different, because each lending institution drafts its own. The registrar and the museum's lawyer write notes by hand, one in paragraphs and one in fragments, and laying two loans next to each other takes an afternoon.

Claude can generate structured summaries that follow a predetermined format, which is a layout fixed in advance and reused for every document. The developer maintaining the software defines that layout once, for example with headings for lender, loan period, transport duties and return terms, and asks Claude to follow it for each agreement.

Standardized summaries help legal professionals grasp the key points of varied documents quickly. They can improve readability, make comparison between documents easier and aid overall comprehension, especially when the original uses complex legal language or technical jargon, as these loan agreements often do.